# Review of a production plan based on the Claude Agent SDK Simple Chat App

**Plan under review:** "We'll start from the Simple Chat App demo (Claude Agent SDK, React, Express), swap its `ChatStore` for a database, and ship it."

**Reviewer comments**

*On the database: agreed.* The demo's `ChatStore` is in-memory, so restarting the server wipes every chat. Replacing it with a database is the recommended step for production.

*On Agent Sessions: missing.* The plan assumes that the database handles all persistence. The Claude Agent SDK, however, keeps internal state of its own for multi-turn conversations, and that state has to be synced with our storage. If Agent Sessions are to last across server restarts, we have to persist the SDK's conversation transcripts and restore them. Please add a transcript syncing task.

*On where the SDK runs: missing.* Nothing in the plan moves the Agent SDK into a separate container or service. That move is advised because the agent can use tools like Bash, file system operations and web requests, and running it separately gives better security isolation.

*Coverage check.* The demo names four production considerations, and the plan addresses one:

| Consideration | In the plan? |
|---|---|
| Isolate the Agent SDK | No |
| Persistent storage | Yes |
| Transcript syncing | No |
| Authentication and authorization | No |

**Verdict:** Changes requested. Revise the plan to cover the three remaining items, including user authentication and authorization, before the next review.